The `/security-review` command, Anthropic's generally available security review workflow, is integrated by some Anthropic customers with a `PreToolUse` hook, which makes the step a harder gate. Deputy CISO Jason Clinton called this approach effective in his July 21, 2026 article. Anthropic's own security team chose differently and placed its hard code review gate at the test/CI (continuous integration) stage of the cycle.